The SDK packages for Claude Platform on AWS, outside Python, are these:

- TypeScript: `@anthropic-ai/aws-sdk`
- C#: `Anthropic.Aws`
- Go: `github.com/anthropics/anthropic-sdk-go/v2/aws`
- Java: `com.anthropic:anthropic-java-aws`
- Rust: `anthropic --features aws`
- PHP: `anthropic-ai/sdk`
- Ruby: `anthropic`

The first five differ from the packages used with Amazon Bedrock. PHP and Ruby have the same package name on both services. The platform-specific SDK client for Claude Platform on AWS is in beta.